End-customer eligibility restricts who can be offered zero data retention (ZDR) by a company building on Claude, where end customers are that company's customers. On the models covered by the company's terms, the offer goes only to eligible business customers, and not all end customers are eligible. Having a user profile doesn't confer eligibility. An end customer that serves Claude onward to its own customers can get ZDR for internal use only.